**The `host-ask-unmute-audio` event (Zoom Video SDK for Web)**

`host-ask-unmute-audio` fires in the Zoom Video SDK for Web when the host asks the current user to unmute. The payload includes a `reason`. In the event-handling guide of the Zoom plugin, a partner-built Claude plugin in Anthropic's knowledge-work-plugins repository, the example handler logs that reason and then shows the user an unmute prompt.

```javascript
// Host asks you to unmute
client.on('host-ask-unmute-audio', (payload) => {
  console.log('Host requested unmute:', payload.reason);
  showUnmutePrompt();
});
```